Long-deferred migrations came within reach at four U.S. organizations using Claude Code, where code modernization and migration initiatives moved over 50 percent faster on average. That finding is IDC's and applies to the four organizations it studied. It is reported in the IDC Business Value Solution Brief for Claude Code, a study that Anthropic sponsored and whose findings Anthropic shared on December 3, 2026.